Two students are making a language-practice game for a university course. One of them handles all the Unity work and assumes that adding Zoom video means the project can remain a single client build with no server. Her teammate asks where the credential for joining a video session is supposed to come from.

The answer in the Unity Video SDK skill of the partner-built Zoom plugin, published in Anthropic's knowledge-work-plugins repository, is the backend. The first step of the skill's implementation path reads: "Backend generates short-lived Video SDK token." Unity's part begins after that, when it initializes the wrapper objects and event bindings and then joins the session with a session name and user identity.

Because the token is generated on the server, the skill lists a backend token endpoint among its prerequisites. The pair therefore need to plan a server component that issues these short-lived tokens alongside the Unity project.